**Q: Hand-placing cache markers for a long Claude chat with a big system prompt and no tools. How many do I need, and which ones move?**

The multi-turn pattern with explicit breakpoints on the Messages API uses two `cache_control` markers. One travels: on every turn it sits on the final block of the final message. The other stays on the system message. In the Python SDK:

```python
client = anthropic.Anthropic()
response = client.messages.create(
    model="claude-opus-5-6",
    max_tokens=1024,
    system=[{"type": "text", "text": "...long system prompt",
             "cache_control": {"type": "ephemeral"}}],
    messages=[{"role": "user", "content": [
        {"type": "text", "text": "What orbits the Sun?",
         "cache_control": {"type": "ephemeral"}}]}],
)
```

The fixed marker matters after a pause. If the system message goes unused for more than 5 minutes and is evicted from the cache, the next request adds it back.